The `tui` setting in Claude Code chooses between the `"fullscreen"` renderer (flicker-free, alt-screen, with virtualized scrollback) and the `"default"` classic main-screen renderer, but it does not reach background sessions opened from agent view. Those sessions always use the fullscreen renderer. Even with the value below in a settings file, they open fullscreen.

```json
{
  "tui": "default"
}
```